**Q: I haven't connected anything yet. Are there skills in Anthropic's Small Business plugin that don't list a required connector at all?**

Yes. Among the skills for running the business, three list none. `business-pulse` builds from whatever exists, or from data you paste in. `job-post-builder` is fully standalone. For `contract-review`, file upload is the primary mode. A fourth comes close: `report-builder` needs any one data source for its connected path, but it is fully functional from a CSV/XLSX upload. The plugin's connector map also states that every skill works with zero connectors, since skills that list a required connector still have a fallback path.